**Q: Our tooling left `managed-settings.json` readable only by root. What does Claude Code do when it can't read the file?**

The cause of the failure decides it. These rules hold when a managed settings file, drop-in file, `managed-settings.d/` directory or MDM profile exists but can't be read, and no admin source supplies a policy.

A read that the operating system denied, as with your root-only file, lets every session start, but without that source's policies. The failure is recorded in `/status` and `claude doctor`, and a run with `-p` prints it to stderr as well.

Any other read failure, an I/O error for example, makes every session exit at startup with a message to contact an administrator.